**Who actually receives Anthropic's model retirement emails?**

*A friend got an email saying a Claude model was retiring. We use that same model through Claude Platform on AWS and saw nothing. Anthropic runs that platform, so shouldn't we have been told too?*

The emails go to customers who have active deployments of the affected model on the Claude API, which may explain your friend's message. On a cloud platform you shouldn't count on an email, and that holds even when Anthropic is the operator, as it is for Claude Platform on AWS. Look up the retirement dates that apply to your platform yourself. Anthropic announces each retirement ahead of time at platform.claude.com/docs/en/about-claude/model-deprecations, and the dates published there cover Claude Platform on AWS.